**What do I put in Bedrock service tier for on-demand?**

*I want ordinary on-demand inference in Claude Desktop on 3P on Amazon Bedrock. Should I type `on-demand` into the service tier setting?*

No, leave it unset. The `inferenceBedrockServiceTier` key, labeled **Bedrock service tier** in the in-app configuration window, is an enum with only two values: `flex` and `priority`. On-demand is what you get when the key is absent.

When you set a tier, the app sends it as the `X-Amzn-Bedrock-Service-Tier` header. A `.mobileconfig` entry for the priority tier looks like this:

```xml
<key>inferenceBedrockServiceTier</key>
<string>priority</string>
```

The key has been available since Claude Desktop 1.5186.0. It is optional with a bearer token, in-app AWS sign-in or a named profile.